End-customer attribution with a user profile, written out in full for the Claude API's Python SDK, looks like this:

```python
profile = client.user_profiles.create(
    name="Example Corp",
    access_type="passthrough",
    external_user_details={"reference_id": "cust-123"},
)
message = client.messages.create(
    model="claude-opus-5-6",
    max_tokens=16000,
    messages=[{"role": "user", "content": "Hello"}],
    user_profile_id=profile.id,
)
```

The first statement registers Example Corp as a customer that buys API access from you, which is what `passthrough` means. The second sends a message to `claude-opus-5-6` attributed to that customer. The profile endpoints take a Developer API key or a token with the `workspace:developer` scope, not an Admin API key. Store `profile.id`, since creation isn't idempotent.